**Why a timestamp can cost a conversation its reasoning**

A coding agent that renders the current time or git status on every call sends different text from one request to the next. The same happens with a working directory, an account or user line, a feature flag, a model or client version string, a token or turn counter, or a memory or instruction file re-read from disk. On Claude Mythos 5.2, Claude Haiku 5.5 and other preserved thinking models, the Claude API checks replayed thinking blocks against the conversation that produced them, and a mismatch drops the reasoning or fails the request. The places to inspect are `system` and the first user message.